`data.type` is the field of a Claude Managed Agents webhook payload that names the specific kind of event, for example `session.status_idled`. A handler switches on it. The envelope also has a top-level `type`, but that one is just `"event"` and does not tell one notification from another. In Python, with `event` returned by the beta SDK method `client.beta.webhooks.unwrap()` and with `notify_user` and `alert_oncall` as the application's own functions:

```python
data = event.data
match data.type:
    case "session.status_idled":
        session = client.beta.sessions.retrieve(data.session_id)
        notify_user(session)
    case "vault_credential.refresh_failed":
        alert_oncall(data.vault_credential_id)
```